**Decision guide: is this a job for Claude Tag?**

Claude Tag places Claude inside a team's Slack workspace, and team members give it work by tagging Claude there. The questions below help decide whether a given piece of work suits it.

**Whose work is it?** Claude Tag is intended for work that belongs to the team. If the task is shared among colleagues, it matches the product's purpose.

**Should other people see the handoff?** The product is built around delegating in the open and keeping everyone in the loop. A task where teammates should know what was asked fits that pattern well.

**Does the team use Slack?** Slack is where Claude gets tagged and where the delegation happens, so a team with a Slack workspace has the setting the product is made for.

**Does the work repeat, or depend on a channel?** A single tagged request is not the only mode. Claude Tag also supports scheduled jobs and channel watching, so recurring work or work tied to a Slack channel is worth considering for it.

**Is the team unsure what to delegate?** Claude Academy has a 9-minute tutorial, "Tasks to try with Claude Tag in your workspace," for that situation. It is a catalog of tasks to try once Claude Tag is in the workspace. Every entry gives the prompt that starts the task and shows what comes back, so a team can compare its own to-do list against concrete cases before choosing a first request.